ThoughtSpot, which offers an agentic analytics platform for business users, powers its AI features with Snowflake's inference API. Through that API it runs models like Claude directly against customers' data inside Snowflake. As Anthropic reported on September 23, 2026, this keeps the data, business context, access controls and AI inside one ecosystem.